The Summary transcript view was one of the choices in a Code session's Transcript view menu in Claude Desktop. Version v1.46388.1, dated 2026-09-04, removed it from that menu. Any session that had Summary selected opened in the Normal view after the change, so those sessions fell back to a view that was still available.